**Claude Approvals comment commands**

Claude Approvals adds a check named **Claude Approvals** to the GitHub pull requests that it evaluates, with a title that says what's still needed, such as **Waiting on human review from any person (1/2)**. The check isn't the only way to deal with it: Approvals also has comment commands for working with it on a pull request. The feature is part of Claude Ship, is in public beta for Team and Enterprise plans, and works on github.com, including GitHub Enterprise Cloud.